**Review this line from my PDF Agent Skill? I wanted to give Claude flexibility.**

> You can use pypdf, or pdfplumber, or PyMuPDF, or pdf2image, or...

That sentence is confusing more than flexible. Offering too many options is a named anti-pattern for Agent Skills: the instructions should not present multiple approaches unless that is necessary. Replace the list with one default and an escape hatch, meaning a single alternative tied to the condition that calls for it:

````markdown
Use pdfplumber for text extraction:
```python
import pdfplumber
```

For scanned PDFs requiring OCR, use pdf2image with pytesseract instead.
````

Here pdfplumber handles ordinary text extraction, and pdf2image with pytesseract applies only to scanned PDFs that need OCR. The exception is still covered, and the instructions say when to take it.